**Inspecting effective settings without starting the CLI**

A program using the Claude Agent SDK for TypeScript can look at the settings that are in effect after merging, with no Claude CLI process launched. So that the lookup matches what the CLI does at startup, it includes MDM (mobile device management) data from plist, HKLM and HKCU. The function is `resolveSettings()`, which release 0.2.136 introduced with alpha status.